**Q: Our team builds on Google Cloud. A colleague told me the credential vault feature for Claude agents only exists on Anthropic's own API. True?**

No. Vaults, the Claude Managed Agents feature for registering third-party credentials once and referencing them by ID at session creation, are offered on three platforms:

- Claude API
- Claude Platform on AWS
- Claude Models on Google Cloud (Anthropic managed)

For Google Cloud, the supported offering is the Anthropic-managed one named in that list. The feature has beta status on all three platforms, and the beta header that covers it is `managed-agents-2026-04-01`.